**I figured a subagent's thread terminates when it completes its task, so I'm waiting for `session.thread_terminated` as my "done" signal. It never shows up. What am I missing?**

Finishing and terminating are different states. In a Claude Managed Agents (beta) multiagent session, a subagent that completes its work goes `idle`, not `terminated`, so finishing does not trigger the `session.thread_terminated` webhook. That event is for child threads that were archived or ran out of retries.

Two kinds of thread behave differently from an ordinary subagent. An advisor thread, opened when the session's advisor is consulted, terminates once the consultation completes. The threads of a workflow run terminate when the server archives them, which happens by the end of the run.